**Can I write a friendlier message for the browser actions I skip after one fails?**

Only the failed call gets your own wording. With the Claude API's browser use tool (`browser_toolset_20260801`), a turn holding several member calls is a batch action. It has the response shape of parallel tool use, but you run the blocks in order rather than concurrently and stop at the first failure. That call's result has `is_error: true` and your error text. Every later call needs `is_error: true` and this exact text:

```json
{
  "type": "tool_result",
  "tool_use_id": "toolu_01FkP8rTz6uYh2mNq4LsXw7v",
  "toolset_name": "browser",
  "content": "Not executed: an earlier action in this turn failed.",
  "is_error": true
}
```